The README of regulatory-legal, a plugin in Anthropic's claude-for-legal repository, describes it as the automated version of the privacy-legal plugin's `reg-gap-analysis`. It suggests pairing the two: regulatory-legal watches, while `reg-gap-analysis` deep-dives. The README names materiality filtering as the plugin's value, reasoning that everything is "technically a regulatory change" and that the plugin learns what actually matters to the user.